A freelance HR consultant serves two clients, one whose mail runs on Google and one whose mail runs on Microsoft. She wonders whether a single HR assistant has a ready connection for both.

Both are covered by the HR plugin in Anthropic's knowledge-work-plugins repository. Its email category includes two MCP (Model Context Protocol) servers, Gmail and Microsoft 365, and it lists no other options.

Plugin files refer to this category as `~~email`, a placeholder for whatever email tool the user connects, so the same workflow text means Gmail for one client and Microsoft 365 for the other. The empty list of alternatives does not close the category, because the plugin is tool-agnostic and any MCP server in the category works. She installs the plugin with these commands:

```bash
claude plugin marketplace add anthropics/knowledge-work-plugins
claude plugin install human-resources@knowledge-work-plugins
```